**Which request formats can Claude Code speak to a gateway?**

An operator checking whether a gateway product can sit in front of Claude Code has three client-facing formats to look for, and finding any one of them is enough. Requests to `/v1/messages` belong to the Anthropic Messages format. Requests to `/model/{model}/invoke` belong to the Amazon Bedrock InvokeModel format. Requests ending in `:rawPredict` or `:streamRawPredict` belong to the rawPredict format of Google Cloud's Agent Platform, formerly Vertex AI. A gateway offering none of these three does not satisfy Claude Code's API format requirement.